**Q: We went back and forth five times on how to grade our Claude app's outputs and I finally said "fine." Good to start building?**

One more step comes first. When approval of an eval's grading method, or of its inputs, takes several rounds of refinement, the final version should be restated in a single message and confirmed once more before anything is built on it.

The reason is that both sides easily lose track of what was actually agreed. After five revisions, your "fine" may refer to a different version than the one the builder has in mind. The `/claude-api build-eval` command in the `claude-api` skill follows this practice at its two sign-offs, so a recap after a long exchange is expected. Read it as the definitive version and give a clear yes only if it matches what you meant.